**`ZoomCCServiceDelegate`, `ZoomCCChatServiceDelegate` and `ZoomCCAppLifecyleDelegate`**

`ZoomCCServiceDelegate`, `ZoomCCChatServiceDelegate` and `ZoomCCAppLifecyleDelegate` are the delegate protocols of the Zoom Contact Center iOS SDK, as listed in the iOS reference map of the Zoom plugin. The plugin is a partner-built Claude plugin for Zoom integrations, published in Anthropic's knowledge-work-plugins repository, and the map belongs to its contact-center skill. The last name is spelled "Lifecyle" in the map, without the second "c" of the ordinary English word "lifecycle".

```
ZoomCCServiceDelegate
ZoomCCChatServiceDelegate
ZoomCCAppLifecyleDelegate
```